**Side by side: `Fallbacks` on the request versus `Fallbacks` on the handler**

A refused Claude request finishes with `StopReason` `"refusal"` and nothing more happens, because fallbacks to another model are opt-in. The Anthropic C# SDK has two opt-in routes. Each has a property called `Fallbacks`, which makes them easy to confuse.

| | Server-side parameter (beta) | `BetaRefusalFallbackHandler` |
|---|---|---|
| Set on | the beta messages request, with `Betas = ["server-side-fallback-2026-07-01"]` | the client's `Handlers` |
| Platforms | documented only for the Claude API and Claude Models on Google Cloud (Anthropic managed), in both `"default"` and array forms | any other platform, on that platform's client |
| List syntax | `new([new("claude-opus-4-8")])` | `[new("claude-opus-4-8")]` |

The syntax row trips people who copy code between the two. A plain collection expression is right on the handler, yet on the request it fails to compile until it is wrapped in `new(...)`.

The handler lives in `Anthropic.Helpers` and keeps state for each conversation. Here it is on `AnthropicClient`:

```csharp
var client = new AnthropicClient {
    Handlers = [new BetaRefusalFallbackHandler { Fallbacks = [new("claude-opus-4-8")] }]
};

var fallbackState = BetaFallbackState.Create();
using (fallbackState.Use()) { ... }
```

`BetaFallbackState.Create()` makes the state for one conversation, and the `using` block scopes it.

One kind of request is excluded from the right-hand column: a `claude-sonnet-5-5` request that sends `between_tools` cannot use the handler.